**Replacing the secret in a Claude Code agent proxy credential**

Editing an agent proxy credential cannot change the secret that the Claude Code agent proxy injects into requests. An edit reaches just the allowed host patterns and the display name, and `GET /v1/compliance/activities` logs it as `ccr_agent_proxy_credential_updated`. A new secret requires a rotation. After one, the credential identifier is new, the name, profile and allowed hosts are unchanged, and anything that pointed at the old credential uses its replacement. The Claude Compliance API records this as `ccr_agent_proxy_credential_rotated`.